To read the code behind the `anthropic` package, for instance the `Anthropic` and `AsyncAnthropic` clients that send synchronous and asynchronous requests to the Claude API, go to GitHub. The Anthropic Python SDK is hosted there under the `anthropics` account, spelled with a final "s". The full repository name is `anthropics/anthropic-sdk-python`, and it is found at https://github.com/anthropics/anthropic-sdk-python.